**Invoice and expense tools in the Zoho Books plugin**

`get_invoice`, `list_invoices` and `get_expense` are three tools provided by the Zoho Books plugin in the Claude marketplace. The first two concern invoices, and the third concerns expenses.

```
get_invoice
list_invoices
get_expense
```

The plugin connects MCP (Model Context Protocol) to Zoho Books for automated billing and finance workflows. According to its listing, Anthropic cannot verify that developers' tools will work as intended or that they won't change.